**Bulk downloads and the limits of blocking them**

Blocking `ssh` on devices does not necessarily prevent bulk copying from a host: in Claude Desktop on 3P, the most permissive download setting, `all`, can take files off a host in bulk and leaves no app log. The strictest setting, `none`, has its own gap, since users remain able to open files, and it should not be treated as a security boundary. Both are values of `remoteFileDownloads`, the key that governs downloads from SSH hosts and WSL in Code.